**We'd like to keep a permanent "QA agent" user in Keycloak so we don't have to rebuild it for each test of our self-hosted Claude Managed Agents grants. Harmless, right?**

It isn't harmless. The test agent's Keycloak user holds the role of every scope, so whoever can start that agent's sessions has every scope. Delete the user after any testing, and add it again when you next need it.

Adding it follows the same steps as any other agent's user, apart from the roles. Add a user with no group, then assign the role of every scope on the **Role mapping** tab. On the **Identity provider links** tab, link the deployment's provider, with the agent ID as **Username** and the grant's `sub` as **User ID**.